**Q: Is there a short Anthropic course on building with MCP? Who's it meant for?**

Claude Academy offers "Introduction to Model Context Protocol," which runs 1 hour and includes 1 quiz. It teaches you to build Model Context Protocol (MCP) servers and clients from scratch with the Python SDK, covering the three core primitives of tools, resources, and prompts. The intended audience is engineers who want to integrate Claude with external tools and services without writing lots of boilerplate integration code. It has three parts: an introduction (2 lessons), hands-on work with MCP servers (2 lessons), and connecting with MCP clients (5 lessons).